**Questions and answers about the `dynamicwhere` skill**

*Where does the `dynamicwhere` skill come from?*
It ships in DynamicWhere.ex, a plugin in the Claude marketplace. The plugin's listing shows it as the only skill included.

*What kind of skill is it?*
The skill is an API reference. It covers the DynamicWhere.ex .NET library, which shares the plugin's name, along with that library's Policies packages.

*What does the library do?*
The skill's own description says that the library provides JSON-driven dynamic filtering, sorting, paging, joins, grouping and aggregation. That makes six kinds of operation, and the description characterizes them as driven by JSON.

*What do those operations run over?*
The same description names two targets: `IQueryable` and EF Core. EF Core is the short form of Entity Framework Core, the name that the plugin's summary spells out in full.

*Which languages does the plugin help Claude write?*
The listing names two, C# and JSON. Its stated aim is to help Claude write both correctly for the DynamicWhere.ex library.

*Do the plugin's summary and the skill's description list the same capabilities?*
They overlap closely but are not identical. The plugin's summary presents the library as handling dynamic filtering, sorting, paging, joins and grouping on Entity Framework Core. The skill's description repeats those five, adds aggregation, calls the operations JSON-driven, and mentions `IQueryable` beside EF Core.